The controller of a regional gym chain knows what her workbook should contain: growth rates, totals, two charts and a year-over-year tab. Her draft request to Claude says only "make a spreadsheet of our quarterly numbers."

Anthropic's Excel Skill (`xlsx`) is the right feature, and the Claude Cookbook notebook "Claude Skills for financial applications" (October 15, 2025, Python) prompts it sheet by sheet. Each sheet gets a name and a list of what belongs on it:

```
Sheet 1 - "Quarterly KPIs":
Create a table with these quarterly metrics for 2024:
[data as JSON]
Add:
- Quarter-over-quarter growth calculations
- Average and total rows
- Conditional formatting for trends
- Line chart showing revenue trend
- Column chart showing customer count

Sheet 2 - "YoY Comparison":
Compare Q4 2024 vs Q4 2023 for all metrics.
Calculate percentage changes and highlight improvements.
```

She can adapt this structure to her membership figures and request the Skill with `[{"type": "anthropic", "skill_id": "xlsx", "version": "latest"}]`.